**Authentication that never calls back**

If a Zoom Windows SDK app starts authenticating and then waits indefinitely with no callback, three explanations are worth checking, per the partner-built Zoom plugin in Anthropic's knowledge-work-plugins repository. The network or a firewall may be blocking the request. The JWT (JSON Web Token) may have an invalid format. The cause the plugin's authentication guide ranks as most common, however, is that the app lacks a Windows message loop.